**Network access controls in Claude Code cloud sessions**

Network access controls govern what the virtual machine (VM) of a Claude Code cloud session can reach. In Anthropic-hosted environments, the VM's network access is limited by default. It can be configured further, either disabled or set to allow only specific domains. This description covers Anthropic-hosted environments only; in a self-hosted environment, which runs on the organization's own infrastructure, network egress is the deployment's responsibility.